A `write` call and an `edit` call take turns in a self-hosted Claude Managed Agents session (beta) that has async tools, because the SDK worker treats the pair as one built-in tool, and calls to the same built-in tool are the only ones serialized in such a session. Without async tools the rule is stricter: every call within a single session thread waits for the previous one. Both rules describe what happens after you set a value greater than 1 for the `EnvironmentWorker` option `max_concurrent_calls` (TypeScript: `maxConcurrentCalls`; Go: `MaxConcurrentCalls`).